**Self-test: the zero data retention eligibility check on Claude Platform**

These questions concern a platform that offers zero data retention (ZDR) to its own customers, called end customers.

1. Anthropic approved your eligibility criteria in writing. What do you record, and which type do you set?
2. One end customer doesn't meet those criteria. Is the check over for it?
3. You have no approved criteria. What do you use?
4. Anthropic gave you a later date for one specific model. What changes?
5. Which credential suits a laptop, and which suits a deployed workload?
6. Anthropic said your end customers apply to it directly. Which process applies?

**Answers**

1. Apply the criteria to each end customer and record the criteria, the date and the result. When marking those who meet them, set the type to `policy`.
2. No. Check it against Anthropic's eligibility list too.
3. Get the eligibility list, which your company receives after accepting the Platform Zero Data Retention terms.
4. Normally the steps are finished before you offer an end customer ZDR on the covered models. For the model with the later date, they're due by that date instead. You might still need to accept the terms before it arrives.
5. Use CLI sign-in on your own machine. Give a workload a Workload Identity Federation token with the `workspace:developer` scope. The credential needs the developer role or higher.
6. Follow "Let end customers apply for zero data retention" instead of running the eligibility check yourself.